A consultant's laptop sleeps on the train, and the Wi-Fi drops along the way. When he opens the lid at a café, his SSH session in Claude Desktop shows `Can’t reach <host>, and automatic retries have stopped.` He leaves it alone for ten minutes, expecting it to recover by itself.

The automatic retries are over, so he needs to select **Retry**. If **Retry** fails, he checks whether the connection also fails outside Claude Desktop by running `ssh` to the host in a terminal on his computer. On Windows that terminal is PowerShell, because Desktop doesn't use the `ssh` in Git Bash or WSL.

If the error shows an `ssh` command under **View details**, he runs that command. Otherwise he builds an `ssh -v` command from the connection's settings. Whether `ssh` succeeds or fails there decides his next troubleshooting step.